**Why would an MCP server report an auth error when my session definitely has a vault attached?**

Check whether any credential in that vault is keyed to the server's URL. Claude Managed Agents (beta) pairs each MCP credential with a server through the credential's `mcp_server_url` value. A vault, which is the set of credentials you register for one end user, can be attached through `vault_ids` and still hold nothing for the server in question.

With no match among the referenced vaults, the platform goes ahead and tries the connection unauthenticated. That attempt errors if the server requires authentication. So compare the URL the agent connects to against the `mcp_server_url` on each MCP credential, and add a credential for that URL if it is missing.